Collecting a complete set of items from a paginated Claude API listing in Python takes no page-handling logic. The rule is to loop over the returned value itself and leave `.data` alone, since `.data` stops at the current page. The Anthropic Python SDK feature behind this is auto-pagination, which applies whenever the return value of any `list()` call is iterated.

```python
listing = client.messages.batches.list(limit=20)

one_page = listing.data                # current page only
everything = [b for b in listing]      # all pages
```

The example lists Message Batches with an `anthropic.Anthropic()` client named `client`.